**Must I write system instructions to support thinking in Claude?**

*I assumed the only system prompt in play was the one I send. With thinking enabled on the Claude API, is that still so?*

Not quite. While thinking is active on a request, the Claude API adds a system prompt that supports it. Thinking is the feature that lets Claude reason through a problem before giving its answer, and the API supplies this supporting prompt itself.

The addition is tied to thinking being active. Keep it in mind when you reason about what a request contains: with thinking on, the messages and system text you wrote are accompanied by this API-added prompt.